Adding a second host to a Claude Tag Bundle credential means sending both hosts, old and new. If the credential lists `api.example.com` and an update sends only `["files.example.com"]`, the first host is gone, because `allowed_hosts` is replaced as a whole; `path_prefixes` works identically. Fields absent from the request, such as `display_name`, are untouched. Since a new host lets the credential match more requests, the beta Claude Tag API (Claude Enterprise organizations only) also needs the secret in `auth` on that update.